Two colleagues at a nonprofit are both working on next year's fundraising. Tomás has not decided whether to focus on events or recurring donors and wants to think it through. Aisha already knows she needs a funder briefing that draws on past reports, notes and several websites, and that it will take many steps.

The state of the goal and the shape of the work decide the mode. Claude Chat suits Tomás, because his goal is still being worked out and a few turns of back-and-forth will move it along. Claude Cowork suits Aisha, because she has a clear deliverable in mind and the work is multi-step, multi-source or long-running. She describes the briefing once and checks back. When Tomás settles on a direction and needs a finished plan built from his files, his job has become a Cowork job too.